The `/weather` example in the Zoom plugin's Team Chat webhook guide illustrates a webhook exchange from start to finish. A user types "/weather San Francisco" in Zoom Team Chat, and Zoom sends a POST request to the chatbot's Bot Endpoint URL. The server receives it with this value, the text that followed the slash command:

```
payload.cmd = "San Francisco"
```

It then calls a weather API and sends a chatbot message back containing the weather data.